Chess tournament arbiters consult a rules helper mostly between rounds, with long quiet stretches while games are played. The developer sends the full rulebook each time and wants the stored copy to last an hour, so he has been sketching a timer that fires dummy requests.

Claude's prompt caching has a setting for that duration. In a Messages API request, the basic marker on a content block is `"cache_control": {"type": "ephemeral"}`. Adding `"ttl": "1h"` sets a 1-hour TTL (time to live); the `type` remains `ephemeral`. He puts it on the rulebook, the last block of his unchanging prefix:

```json
"system": [
  {
    "type": "text",
    "text": "<tournament rulebook...>",
    "cache_control": {"type": "ephemeral", "ttl": "1h"}
  }
]
```

He can confirm hits afterward in the response's `usage.cache_creation_input_tokens` and `usage.cache_read_input_tokens`.